**Q: Bash one-liner to grab just the top config block of a plugin's `.local.md` file?**

That block is the YAML frontmatter, the lines between the `---` markers. For Claude Code plugin settings files such as `.claude/my-plugin.local.md`, the plugin-settings skill in the plugin-dev toolkit uses `sed`:

```bash
FRONTMATTER=$(sed -n '/^---$/,/^---$/{ /^---$/d; p; }' "$FILE")
```

Here `$FILE` is the path to the settings file. The range `/^---$/,/^---$/` selects the lines from one marker to the next, `/^---$/d` deletes the marker lines themselves, and `p` prints what remains. `FRONTMATTER` therefore ends up holding the lines between the `---` markers without the markers, ready for extracting individual fields such as `enabled`.